**Decision guide: which Claude Code version does your agent view workflow need?**

Agent view is the Claude Code screen, opened with `claude agents`, for dispatching and watching background sessions. It remains a research preview. Match your need to the release that first supported it.

| You want to | First release |
| --- | --- |
| Use agent view at all | v2.1.139 |
| Dictate tasks and replies | v2.1.145 |
| Background a busy session on Windows | v2.1.195 |
| Be alerted instead of watching rows | v2.1.198 |
| Get a draft pull request without being asked | v2.1.198 |

**Basic use.** Version 2.1.139 introduced the feature as a research preview, so nothing older has it.

**Voice.** Dictation reached two fields in v2.1.145: the dispatch input for new tasks and the reply input in the peek panel, where you check on a session and answer it.

**Windows.** Version 2.1.195 carried in-flight background work over when a session was backgrounded on Windows. It also removed the blank screen of up to five seconds when attaching to a stopped session, and it let a supervisor (the background service that manages session processes) exit and free its lock when it couldn't accept connections.

**Alerts.** In v2.1.198, three events began sending a notification through `preferredNotifChannel`: a background session needing input, finishing, or failing. For automation, the `Notification` hook fired with `agent_needs_input` or `agent_completed` as its type.

**Pull requests.** The v2.1.198 behavior covered background sessions that isolated their work in a worktree. On finishing, such a session committed, pushed its own isolated branch and opened a draft pull request. It never pushed `main` or `master`.